Member removal on a Claude Team plan frees a seat but does not produce an immediate credit or refund. The seat that the removed member held becomes available, and the organization can assign it to another member. This holds whether the Team plan is billed monthly or annually, so a removal during an annual subscription year has the same effect as one during a monthly cycle.